**Why a late joiner misses earlier Zoom commands**

Suppose a broadcast goes out in a Zoom Video SDK session and another participant joins afterward. The newcomer will not receive that earlier message. The reason, as noted in the partner-built Zoom plugin's Linux guide in Anthropic's knowledge-work-plugins repository, is that nothing retains these custom messages for later delivery: the SDK's command channel does not persist commands.